**Q: I run a repo that lists Claude plugins. Is there a ready-made CI check for it, or do I have to assemble one myself?**

There is a ready-made one. The GitHub repository anthropics/claude-plugins-community contains an action called `validate-plugins`, which its README describes as canonical CI validation for Claude plugin marketplace repositories. It is a single composite action that runs every check, so a workflow calls one step instead of wiring up separate tools for schema validation, policy rules and per-plugin checks. The action is designed to be dropped into any `*-plugins` repo unchanged. It lives at `.github/actions/validate-plugins` in that repository, needs only `contents: read` permission and uses no secret.